**Q: Claude for Healthcare has two skills with "extract" in the name. I assumed they were basically duplicates. Aren't they?**

No, they produce different outputs from different inputs. In the Claude for Healthcare plugin, clinical-note-extract works on clinical notes and extracts structured data from them, with span-level provenance (values traced to the span of the note they came from) and null-safety.

The doc-extract skill is more general: it extracts plain text from a document file. The formats it handles are PDF, DOCX, XLSX, PPTX, RTF, and plain text, markdown or HTML.

If the goal is the text of a PDF or spreadsheet, doc-extract is the match. If the goal is structured data from a clinical note, clinical-note-extract is the match.